An organization-owned Plugin's installation settings mix two kinds of target: the whole organization and individual RBAC Groups. A Claude Enterprise administrator who wants just one kind can filter the list that the Plugins API returns from `GET /v1/organizations/plugins/{plugin_id}/installation_settings`. Passing `rbac_group` keeps the groups' settings, while passing `organization` keeps the organization-wide one. The filter is the optional `target_type` query parameter of List Plugin Installation Settings.